Programmatic Tool Calling (PTC) in the Claude API has Claude write code that calls tools from the code execution environment, often in loops. One of the conditions under which PTC is most beneficial concerns the tools themselves: they should be safe for programmatic, repeated execution without human oversight. This condition sits alongside the others that favor PTC, such as large datasets that need filtering, dependencies between calls, and repeated calls across similar entities.